In a file-based Claude Code subagent, the system prompt is the markdown body under the frontmatter. When the subagent is defined in JSON for the `--agents` flag, that text moves into a field called `prompt`, and the agent's name becomes the top-level key whose value holds the definition:

```bash
claude --agents '{
  "code-reviewer": {
    "description": "Expert code reviewer. Use proactively after code changes.",
    "prompt": "You are a senior code reviewer. Focus on code quality, security, and best practices."
  }
}'
```

Avoid beginning a key such as `code-reviewer` with `-`.